Litigation Legal is one of the 12 practice-area plugins that Anthropic released for Claude, each of which packages frequently run tasks for a specific legal role. This plugin manages matter intake and portfolio tracking, legal holds, demand letters, subpoena triage, chronologies, deposition preparation, privilege logs, and brief drafting.